Under `client.messages().batches()`, the Anthropic Java SDK groups its support for Batch processing, the Claude API feature that works with message batches. `client` is an `AnthropicClient`, which `AnthropicOkHttpClient.fromEnv()` can create. The namespace is nested: `messages()` comes first, then `batches()`. Batches can be listed and paginated through with the SDK.

```java
import com.anthropic.client.AnthropicClient;
import com.anthropic.client.okhttp.AnthropicOkHttpClient;

AnthropicClient client = AnthropicOkHttpClient.fromEnv();

client.messages().batches(); // message batches namespace
```